**Q: A colleague came back from a Claude Academy course for teachers talking about "the four Ds." What are they?**

Your colleague means the 4D Framework of AI Fluency, which is taught in the Claude Academy course "AI Fluency for pK–12 educators." Its four competencies are Delegation, Description, Discernment and Diligence. They are interconnected, and the course presents them as the grounding for every productive AI collaboration as an educator. It also teaches them in pairs: the Description-Discernment loop is applied to creating high-quality outputs, and the Delegation-Diligence loop is applied to working ethically with AI.